**Q: Where do I find the alert rule for scheduled runs that never kick off, and what has to be in place first? Newish to operating self-hosted Claude Managed Agents.**

The rule is `CMAScheduledRunsMissed`, and it's in `monitoring/prometheus-alerts.yaml` inside your release's archive. It alerts you when a scheduled run starts no session.

Set it up in this order:

1. Send your server's metrics to Prometheus.
2. Load the `CMAScheduledRunsMissed` rule from that file.

Once the alert fires, open the server's log and look for `deployment_id`. That value identifies the affected scheduled deployment, meaning the agent that was set to run at that time. The alert concerns runs that start no session, so read the session history to check whether a started run finished its work.